Owen administers developer tools and keeps a list of blocked MCP server addresses for Claude Code. He wants to know whether blocking an address also stops an Anthropic-provided server or a connector that leads to the same place.

Claude Code 2.1.318 widened what URL entries in `deniedMcpServers` block. They now also block Anthropic-provided servers whose upstream URL matches the entry. They block connectors in cloud sessions and on self-hosted runners as well, with a condition: the session must be given the connector's own URL. Otherwise, the connector has to be denied by name. Owen keeps his URL entries and, for connectors whose own URL a session isn't given, denies them by name.